`/v1/organizations/rbac_groups/{rbac_group_id}` addresses a single group in the Claude Enterprise Admin API, and the HTTP method decides what happens to it. `GET` returns the group and needs `read:rbac_groups`. `POST` changes its `name`, and `DELETE` removes the group; both need `write:rbac_groups`. All three methods work on groups the enterprise created directly (`source_type: "direct"`). On a group provisioned by the identity provider (`source_type: "scim"`), only `GET` succeeds, and a rename or delete returns 400.